A reporting analyst at an online stationery seller receives revenue in euros from one storefront and in yen from another, and the two close their days at different hours. Adding the totals as they stand would mix figures that do not match.

For this, the Business Context Skills - Automations.app plugin in the Claude marketplace offers `business-context-currency-timezone`. According to the listing, the skill specifies the reporting currency, the FX (foreign exchange) source and date, the time zone and the calendar cutoffs. It does so "without silently combining incompatible metrics."

Each item answers part of the analyst's problem. The reporting currency and the FX source and date concern the euros and yen, while the time zone and calendar cutoffs concern when a day or period ends. He gets the skill by adding the plugin through "Add to Claude" on its marketplace page.